**Describing a tool's input with Zod (Anthropic TypeScript SDK)**

A TypeScript project that already models its data with Zod can describe a Claude tool's input the same way. The Zod object goes in `inputSchema`, next to the tool's `name`, its `description` and the `run` function that does the work. The beta helper that accepts this shape is `betaZodTool`, and its import path in the Anthropic TypeScript SDK is `@anthropic-ai/sdk/helpers/beta/zod`.

```ts
import { betaZodTool } from '@anthropic-ai/sdk/helpers/beta/zod';

const tool = betaZodTool({
  name: 'get_weather',
  description: 'Get the current weather in a given location',
  inputSchema: z.object({
    location: z.string().describe('The city and state, e.g. San Francisco, CA'),
    unit: z.enum(['celsius', 'fahrenheit']).default('fahrenheit'),
  }),
  run: async (input) => `Weather for ${input.location} in ${input.unit}`,
});
```